Client-initiated shutdown in the Model Context Protocol (MCP) stdio transport, specification version 2026-07-28, is a three-step sequence that the client SHOULD follow. First, it closes the input stream to the child process, which is the server. Second, it waits for the server to exit. Third, if the server has not exited within a reasonable time, it forcibly terminates the process with the mechanism appropriate for the operating system.